# Questions and answers: streaming, messages and compaction in the Go SDK

These answers concern the streaming tool runner in the Anthropic Go SDK, created with `client.Beta.Messages.NewToolRunnerStreaming()`, which streams the loop between Claude and your tools. Compaction, the replacement of history by a summary, needs the `compact-2026-09-04` beta in `Betas` and is scheduled with `CompactBeforeNextTurn()`.

**How do I get the compaction message when I only see events?**
Consume the turn's events, then call `runner.LastMessage()`.

```go
for !runner.IsCompleted() {
	for event, err := range runner.NextStreaming(ctx) {
		if err != nil {
			log.Fatal(err)
		}
		_ = event // handle the event here
	}
	message := runner.LastMessage()
	if message.StopReason == "compaction" {
		fmt.Println(message.Usage.Iterations)
	}
}
```

**What identifies that message?**
It has the `StopReason` `compaction`, and the summary sits in content block one. Otherwise it arrives like any other message.

**Why does it report zero tokens?**
The top-level `Usage.InputTokens` and `Usage.OutputTokens` of a compaction response are 0. Its cost appears under `Usage.Iterations`.

**Does it count against my API call limit?**
No. `MaxIterations` ignores the compaction response.

**How do I add a user message during a run?**
Append to the exported field with `runner.Params.Messages = append(runner.Params.Messages, msg)`, or use the helper:

```go
runner.AppendMessages(anthropic.NewBetaUserMessage(
	anthropic.NewBetaTextBlock("Now check the weather in London too"),
))
```

**Is there a moment when I must not do that?**
Yes. While the compaction response is streaming, leave `Params.Messages` alone, because the response is about to replace those messages. Appending or replacing then terminates the stream with an error, although your messages survive. Changing other params at that point is still allowed.